Three aquariums want to license the same exhibit-label writer, and each buys software through a different vendor: one through Microsoft, one through Google, one through Amazon. The developer tuned the prompts on Claude Opus 5 and dreads redoing that work for whatever model each vendor carries.

All three customers can reach Claude Opus 5, which is offered on seven platforms:

- Microsoft: Microsoft Foundry.
- Google: Claude Models on Google Cloud (Google managed) and Claude Models on Google Cloud (Anthropic managed).
- Amazon: Amazon Bedrock, Amazon Bedrock (bedrock-runtime), and Claude Platform on AWS.
- Direct: the Claude API.

The model ID is `claude-opus-5` except on Amazon Bedrock (`anthropic.claude-opus-5`) and bedrock-runtime (`global.anthropic.claude-opus-5`). Claude Opus 5 is a legacy model, so the developer should also consider migrating to Claude Opus 5.6, the current Opus model.